Ben, a copywriter, had a long unsent message typed into Claude for Android. After his agency blocked phone apps, the work organization vanished from the app and the draft went with it. A colleague's phone showed only a vague error and kept its contents.

Both outcomes fit the Mobile app restriction setting on Team and Enterprise plans. Newer versions of Claude Mobile apps may hide the organization and later remove its saved copy from the phone, unsent drafts included. Nothing is deleted from Ben's account itself. Older versions are blocked as well, but they may display a generic error and don't remove saved data. A phone that is offline also keeps its copy, so an owner shouldn't assume every device has been cleared.